Sheet-music catalogues reach an orchestra's librarian as PDFs, and a developer wants Claude to pull the titles out. Her draft instruction says, "Use the pdf library to process the file." It never says which package is meant, and it takes for granted that one is present.

An Agent Skill, a set of instructions in a `SKILL.md` file that Claude follows in a code execution environment, should not assume packages are installed. It should name the dependency and show it in use. For Python:

````markdown
Install required package: `pip install pypdf`

Then use it:
```python
from pypdf import PdfReader
reader = PdfReader("file.pdf")
```
````

Where the Skill runs matters too. On claude.ai, Skills can install packages from npm and PyPI. On the Claude API there is no network access and no runtime package installation, so she should verify there that the package is already available.